**"It's probably just our old CA" – is that a valid explanation without the fingerprint?**

*There's a certificate on our Claude Enterprise MCP tunnel that isn't on my list, and a colleague says it must be a CA we forgot to record.*

Only under narrow conditions. A certificate authority (CA) with no recorded fingerprint, old or new, accounts for one certificate under **Certificates** only if both of these also hold:

* A running proxy might still serve that CA.
* An extra-CA case applies: a replacement failed or is unfinished, a CA was lost, an install that ever connected prints nothing or a fingerprint not listed under **Certificates**, or you went back to the old CA.

It explains one certificate, not several. If either condition fails, your colleague's theory doesn't account for it.